In Claude's Compliance API, the `read:compliance_org_data` scope describes organizations rather than the people in them. A Compliance Access Key with this scope reads organization metadata (names, types, roles, and groups) and the effective settings in force for organizations under the Claude Enterprise parent organization. It stops short of user listings and group membership, both of which require `read:compliance_user_data`.